**Q: Can someone explain why Java examples for Claude use `flatMap` just to print the answer? I only want the words on my console.**

The reply from the Claude API is a `Message` made of content blocks, and text is only one kind of block. The Anthropic Java SDK idiom streams those blocks, keeps the text ones and prints each:

```java
Message response = client.messages().create(params);
response.content().stream()
    .flatMap(block -> block.text().stream())
    .forEach(textBlock -> System.out.println(textBlock.text()));
```

The `flatMap` step does the filtering: `block.text().stream()` passes along only blocks that hold text. There are two `text()` calls with different jobs. The first gets the text block out of a content block, and the second returns the words that `println` writes. `Message` is imported from `com.anthropic.models.messages`, and `params` is your `MessageCreateParams`.